**Q: Building a language tutor on Claude where lessons run dozens of back-and-forth turns. Which caching approach suits that?**

Use automatic caching. It is the best fit for multi-turn conversations whose message history keeps growing, which describes a tutoring session well. You add a single `cache_control` field at the top level of each Messages API request. The system then sets the cache breakpoint, the marker where the cached portion ends, on the last cacheable block and caches all content up to and including that block. As the student and Claude exchange more messages, the breakpoint moves forward by itself. Later requests that share the same prefix reuse the cached content automatically, so your code never has to track which message should carry the marker.